To look up orders, Claude has `get-order`, `get-orders`, `get-order-by-external-id` and `get-order-routing`. For fulfillments there are `get-fulfillment`, `get-fulfillments` and `get-fulfillments-by-order`, and for shipping `get-shipments-by-order` and `get-shipping-request`. These nine lookup tools are among those listed for the Pipe17 connector, the Claude marketplace connector that opens a user's account on the Pipe17 order management system to Claude.